**What a tunnel proxy does when logging and shutdown are left unconfigured**

Thirty seconds is the time that requests still in progress get when the proxy of an MCP tunnel (Claude Platform, research preview) shuts down gracefully. That `30s` wait comes from the default of `shutdown_timeout`, and setting the field changes it. Log output, meanwhile, is produced at `info` level when nothing else is chosen. An operator who prefers `warn`, `error` or `debug` output puts that value in `log_level`.